Five checks are requested on top of the OWASP categories when Claude reviews a pull request for security: race conditions or TOCTOU issues, SSRF (server-side request forgery), unsafe deserialization, insecure cryptographic practices, and secrets or credentials hardcoded in the code. The list is titled "Additional Security Checks" and belongs to the security review example prompt in the solutions guide of Anthropic's Claude Code Action repository, anthropics/claude-code-action.